**Three EFS buckets, six notifications**

A platform with `us`, `eu`, and `global` buckets for Enterprise Frontier Safeguards (EFS, beta) on Google Cloud sets up six notifications, two per bucket, so that Safety Cases and Safety Notices don't go unseen. One watches `review-cases/` and the other `review-notices/`, both using `--event-types=OBJECT_FINALIZE` and `--topic=efs-cases`. Enable `pubsub.googleapis.com` in the bucket's project first, and finish by creating a subscription for your on-call or ticketing tool, which is what delivers the alerts. The command behind each notification is `gcloud storage buckets notifications create`.